Marking a brief system prompt with `cache_control` doesn't guarantee that Claude caches it. When the text up to the marker is too short, the Claude API raises no error and silently skips caching, leaving `cache_creation_input_tokens: 0`. The threshold at work is the minimum cacheable prefix, which is set per model: 512 tokens on Claude Opus 5, for instance, and 4096 tokens on Claude Haiku 4.5.